Before writing any code, a developer at a museum's digital team lists what she must arrange to read her organization's Claude events from a script. She isn't sure whether she starts by generating a key or by switching something on.

Setting up the Compliance API takes two steps in order. First, enable it for the organization. Then create a credential: either a Compliance Access Key, which has scoped permissions, or an Admin API key.

Both key types can read the Activity Feed if they carry the `read:compliance_activities` scope. Chats, files, projects, and session transcripts require a Compliance Access Key with the relevant scope, and serve Claude Enterprise data only. A standalone Claude Console organization uses Admin API keys. Organizations on Claude Platform on AWS or Claude Models on Google Cloud (Anthropic managed) don't create these keys; they use their platform's credentials.